Top performance in internal benchmarks is one of the key results that Anthropic reports in its case study on Nomura Research Institute (NRI), a Japanese firm that uses Claude in Amazon Bedrock for document analysis. These benchmarks were internal to NRI. The model that Anthropic's case study names as reaching that top performance is Claude 3.5 Sonnet.